**Quick rule, please: when must a customer be eligible to get EFS through us?**

Two situations require it under Enterprise Frontier Safeguards (EFS), in beta for customer traffic. One: your offering is promptable (end users send open-ended prompts and get open-ended output) and you hold the key and the bucket for safety data. Every customer getting EFS must then be eligible. Two: a customer holds their own key and bucket. That customer must be eligible whether or not the offering is promptable. The remaining combination, a non-promptable offering where you hold the key and bucket, has no eligibility check on Claude Platform. On a cloud platform, Claude Platform on AWS included, ask your account team about that combination first.